**README excerpt: running our Console-built agent from Python**

This repository holds no agent definition. The agent was created, configured and tested in the Claude Console's visual interface for Claude Managed Agents, which allows all of that work before any code exists. The code here does the remaining job: it runs the finished agent through the API.

*Release stage.* Managed Agents and the Console agent builder are both in beta. The feature's required beta header is `managed-agents-2026-04-01`.

*Values to collect.* Open Console and copy two identifiers. A session references both.

| Value in Console | Python argument | Sample value |
| --- | --- | --- |
| Agent ID | `agent` | `agent_01J8XkN5uT3vHpLqRfWdY2` |
| Environment ID | `environment_id` | `env_01K2mPsT7hNwR4jXuLvCqD8` |

*Starting a session.* With the Python SDK, the method is reached through `client.beta`, the SDK's beta namespace:

```python
session = client.beta.sessions.create(
    agent="agent_01J8XkN5uT3vHpLqRfWdY2",
    environment_id="env_01K2mPsT7hNwR4jXuLvCqD8",
    title="My first session",
)
```

Replace the two sample IDs with the ones copied from Console. The third argument, `title`, sets the session's title, and its text is written in code.

*Argument names.* The two ID arguments are not named alike. The agent ID is passed as `agent`, with no suffix, and the environment ID is passed as `environment_id`.

*Before merging a new ID.* Copy the IDs only once the agent works as expected in Console.